**Q: How does the setup interview in Anthropic's employment-legal plugin start? Does it jump straight into questions about my handbook?**

No, a short framing statement comes first. The cold-start-interview skill, part of the employment-legal plugin in Anthropic's claude-for-legal repository, scripts Claude's opening like this: "Employment law is the practice area where "it depends" is most often the honest answer. I need your map before I can tell you anything useful — where are your people, and what have you already dealt with?"

The "map" is your jurisdictional footprint, meaning the states and countries where you have employees. Claude is told to say up front that it needs two things before it can be useful: where your people are, and what you have already handled.